**What does "effort" actually do in Claude Code?**

*I just started with Claude Code and noticed an effort option. Is it a speed setting or something?*

The effort level tells the model how many resources to spend on the task in your prompt. At the lowest level, the model tries to meet your objectives with as little as possible, which means fewer tool calls, fewer tokens and less work overall. At the maximum, you are signaling that the model can and should use as many resources as it needs to complete those objectives. Speed is affected indirectly, because an effort level that is too high for the task produces longer response times, but the thing you are controlling is how much the model spends on the job.